`DlpWebhookResponseError` in Claude Enterprise Inference hooks means your AI security server replied with HTTP 200 but the body was larger than 64 KiB or wasn't a valid verdict. Had the status been anything else, even a redirect, the entry would be `DlpWebhookStatusError`, which can also display the status and the size of the request body Anthropic sent, for example `HTTP 413` · `1.3 MB`. Each of the two counts toward the circuit breaker that stops enforcement, except in shadow mode, where denies block nothing and no error counts.